**Q: My host indexes MCP tools for search once, at connect time. One server changed its tools and my search results never showed it. How do I keep the index current?**

Listen for change notifications and re-index. In a Model Context Protocol (MCP) host doing progressive discovery, the search catalog is the index the model searches to find tools. Check whether the server declares `listChanged: true` for tools. If it does, open a `subscriptions/listen` stream with `toolsListChanged: true`. Whenever the server sends `notifications/tools/list_changed`, re-index the search catalog. The condition matters: this guideline applies to servers that declare `listChanged: true` for tools, so look at that declaration before opening the stream.